**Getting an empty context: one-shot calls versus streaming input**

How you obtain a blank context in the Claude Agent SDK depends on how you send prompts. If each request is its own one-shot call, make a new `query()`, which has no history from the outset. If many prompts share one connection, an arrangement called streaming input mode, you need a way to reset partway through. That reset is the `/clear` command, sent as a prompt.